**Placeholders or `headersHelper` in a plugin's server entry**

A plugin's remote MCP server entry that relies on a placeholder or on `headersHelper` affects sign-in in Claude Desktop on 3P (third-party). Replacing the server with a `managedMcpServers` entry is the fix when Claude is unable to use it. Users in this situation see "This connector is provided by a plugin, and you can't sign in to it here." Before Claude Desktop 19.28495.1, the same message reads "cannot" where it otherwise reads "can't".